**Price ladder from Claude Haiku 5.5 to Claude Fable 5.2**

*If I step up from Sonnet 5.6 to Opus 5.6 or Fable 5.2, how much more am I paying? And do I lose context by stepping down to Haiku?*

Each step up from Sonnet doubles the base price. Input / output rates per million tokens are:

| Model | Input / output |
| :--- | :--- |
| Claude Fable 5.2 | $8 / $40 |
| Claude Opus 5.6 | $4 / $20 |
| Claude Sonnet 5.6 | $2 / $10 |
| Claude Haiku 5.5 | From $0.10 / $0.50 |

The Claude Haiku 5.5 figures are starting prices, as the word "from" signals. Stepping down costs you no context: all four models have a 1M-token context window and a 128K max output on the synchronous Messages API.